**`prefix_mismatch_behavior` in production on Claude Fable 5.2**

`prefix_mismatch_behavior` decides what the Claude API does when a Claude Fable 5.2 request fails the prefix check, the test that catches edits to `system`, `tools`, or earlier messages. The default, `"error"`, returns a 400 error. The alternative, `"drop_block"`, removes the affected thinking blocks and continues, and it needs the `thinking-binding-controls-2026-08-01` beta header:

```text
thinking.block_binding.prefix_mismatch_behavior = "drop_block"
```

Use `"drop_block"` only as a stopgap while you fix the edits, because dropping blocks can raise output tokens. Monitor the 400 errors or the `input_transformations` entries.